Turning a one-line prompt into a slide deck from Go takes five request fields on the Messages API: a model, a token limit, a container that loads a skill, a code execution tool and the user message. In this Anthropic Go SDK example, the model is `claude-opus-5-6`, the limit is 16000, and the skill is Anthropic's `pptx` Agent Skill.

```go
params := anthropic.MessageNewParams{
    Model:     "claude-opus-5-6",
    MaxTokens: 16000,
    Container: anthropic.MessageCreateParamsContainerUnion{
        OfContainers: &anthropic.ContainerParams{Skills: []anthropic.SkillParams{
            {Type: anthropic.SkillParamsTypeAnthropic, SkillID: "pptx", Version: anthropic.String("latest")},
        }},
    },
    Tools: []anthropic.ToolUnionParam{
        {OfCodeExecutionTool20260521: &anthropic.CodeExecutionTool20260521Param{}},
    },
    Messages: []anthropic.MessageParam{
        anthropic.NewUserMessage(anthropic.NewTextBlock("Create a 3-slide presentation on tide pools")),
    },
}
response, err := client.Messages.New(ctx, params)
```